`client.beta().agents().create(...)` and `client.beta().sessions().create(...)` are the two calls that make up the minimal Claude Managed Agents flow in the Java SDK, where the feature sits under the `beta()` namespace. The first call takes `AgentCreateParams` and returns a reusable, versioned agent. The second takes `SessionCreateParams` and starts a session that references that agent.

```java
var agent = client.beta().agents().create(AgentCreateParams.builder()
    .name("Coding Assistant")
    .model(BetaManagedAgentsModel.of("claude-opus-5-6"))
    .build());

var session = client.beta().sessions().create(SessionCreateParams.builder()
    .agent(agent.id())
    .environmentId(environment.id())
    .build());
```

Here `environment` is an environment created earlier with `client.beta().environments().create`.